**I'm trying to keep request counts low. Does closing out a cancelled async tool call cost me an extra round trip to Claude?**

It doesn't. Ending an async tool call on the Claude API needs no dedicated request, and the handling depends on whether the conversation goes on.

If your application has stopped work on the conversation, put the `failed` result in your stored `messages` and leave it there. It takes effect the next time you send that conversation.

If you're ending one call while the conversation continues, include the `failed` result in your next request. When the last response has a server tool call or MCP connector call with no result, follow the rules for requests with server tools.